**I'm new here and was told our company has its own Cowork plugins. Where do I look, and how do I tell them apart from Anthropic's?**

Look in your Directory in Claude Cowork. A plugin published through your organization's private marketplace, the catalog of company-approved plugins that an admin manages, shows up there alongside the public Anthropic plugins. You can tell which is which by the label: the internal ones are marked as coming from your company.

Depending on how each plugin was published, it may be waiting for you to install it, or it may already be installed. If you see no company plugins at all, keep in mind that some organizations haven't set up a private marketplace yet.